**I've heard Claude Code's path checks on copying and moving files only cover the bare `cp` and `mv` commands, so writing `/bin/cp` gets treated differently. Still true?**

No. Claude Code 2.1.321 changed `cp` and `mv` spelled by a path, such as `/bin/cp`, to get the same path checks as plain `cp` and `mv`. From that version on, naming the program by its path rather than by its bare name makes no difference to those checks, and the change covers both the copy command and the move command.